**If a teacher links a full science lesson and Claude fetches it successfully, I assume the `k12-lesson-differentiation` skill can skip the standards lookup. Is that so?**

No. The skill's science reference, in the anthropics/k12-teacher-skills repository, states in bold: "Fetching the lesson completes Step 1 only — it does NOT replace standards grounding." After the fetch, Claude is told to continue to Step 2, which is named "Ground in standards". A linked lesson gets no exemption compared with an uploaded one. The reference treats skipping Step 2 after a URL fetch as the same critical failure as skipping it for an uploaded lesson.